**Narrowing a range of widths until one pixel separates pass from fail**

A width of 1 always meets the Claude API's image limits, and an oversized image's own width never does, so halving the range between them finds the largest passing width. Tall images are flipped first and flipped back. Rounding matters: with an aspect of 2, width 1001 gives 500.5, which must become 500 under the half-to-even rule that the API and Python's `round()` share. Keep that rule in any other language. The Python function is `resized_size`.

```python
import math

def resized_size(width, height, max_edge, max_tokens):
    def fits(w, h):
        return (math.ceil(w / 28) * 28 <= max_edge and math.ceil(h / 28) * 28 <= max_edge
                and math.ceil(w / 28) * math.ceil(h / 28) <= max_tokens)
    if fits(width, height):
        return width, height
    if height > width:
        h, w = resized_size(height, width, max_edge, max_tokens)
        return w, h
    aspect = width / height
    lo, hi = 1, width  # lo always fits; hi never fits
    while lo + 1 < hi:
        mid = (lo + hi) // 2
        if fits(mid, max(round(mid / aspect), 1)):
            lo = mid
        else:
            hi = mid
    return lo, max(round(lo / aspect), 1)
```